A site reliability engineer is reviewing a colleague's deployment and asks a direct question: does the isolated box where the agent runs hold the long-lived credential for the whole job queue?

The deployment follows the self-hosted sandboxes examples for Claude Managed Agents, Anthropic's hosted runtime for stateful, tool-using agents, in the anthropics/claude-quickstarts repository. There, a self-hosted environment is a work queue, and its credential is the environment key minted in the Console. On Daytona, Modal or Vercel, the sandbox no longer holds that key. Each sandbox gets a per-session secret instead, and a work item that arrives without one is refused.

The answer depends on the provider. The `cloudflare-containers/` example still has to pass the environment key into the container. Per-session secrets arrived in SDK version 0.124, which is now the minimum for `@anthropic-ai/sdk` and `anthropic` in these examples.